**Every new team we onboard needs its own Claude workspace with three or four people in it. Our platform tooling is all code, so which API handles that?**

The Admin API does. A workspace is a way to separate projects, environments or teams inside one Claude Platform organization, and the Admin API has endpoints to create workspaces, list them, archive them, and add, update or remove their members.

These calls need Admin API credentials, such as a Console Admin API key or an access token with the `org:admin` scope. Workspaces and organization members are managed at the organization level, not from inside a workspace, so a key scoped to a single workspace won't work for this tooling. Only organization admins can create workspaces.